**Which identifier goes in the URL?**

Lucía is building an internal admin panel with a "check connection" button beside each place where her company sends traces. Each row holds a friendly label and an ID, and she is unsure which belongs in the request, and which headers she must send.

The button should call the Claude API's Test a Telemetry Destination endpoint:

```
POST /v1/organizations/telemetry_destinations/{destination_id}/test
```

It has one path parameter, `destination_id`. This is a string holding the ID of the destination to test, and it starts with `tdst_`. Lucía uses the value with that prefix, which also gives her an easy sanity check in the panel's code.

The `anthropic-version` header is an optional string on this endpoint. When she chooses to send it, it looks like `anthropic-version: 2026-10-21`.